**We're choosing a model for a legal product ourselves, and I'm curious what another company in the space looked for. What mattered most to Legora?**

Intelligence and adaptability were Legora's priorities when it evaluated AI models, according to Anthropic's customer story about the European legal technology company. Its platform needed a model that could handle complex legal workflows. It also needed one flexible enough to evolve as client needs change. Legora selected Claude, and the story attributes the choice to Claude's instruction following and flexibility. Legora's CEO, Max Junestrand, pointed to instruction following and to building agents and agentic workflows as areas where his company found Claude strong.